**Troubleshooting: advisor guidance ends abruptly**

*Applies to:* the beta advisor tool (`advisor_20260301`, header `advisor-tool-2026-03-01`) on the Claude Messages API, where an executor model consults an advisor model, with `max_tokens` set on the advisor's tool definition.

*Symptom:* the advice seems incomplete.

*Confirm truncation.* Look inside the `content` of the `advisor_tool_result` block. If the advisor reached its cap, `stop_reason` is `"max_tokens"`. This holds for any advisor model and for both result variants, the plaintext `advisor_result` and the encrypted `advisor_redacted_result`:

```json
{
  "type": "advisor_tool_result",
  "tool_use_id": "srvtoolu_abc123",
  "content": {
    "type": "advisor_redacted_result",
    "encrypted_content": "EqQBCkYIBRgCIiQ3YTAwMjY1Mi1mZjM5LTQ1NGUtODgxNC1kNjNjNTk1ZWI3Y...",
    "stop_reason": "max_tokens"
  }
}
```

A second signal lives in the advice itself. The API adds a notice naming your cap, such as `[Advisor output truncated at max_tokens=2048.]`, so the executor learns of the cut in its own context. Your client can read that notice too when the result is a plaintext `advisor_result`. Neither signal is produced unless the tool definition sets `max_tokens`.

*Measure the headroom.* Find the matching `advisor_message` entry in `usage.iterations` and compare its `output_tokens` with the cap.

*Choose a response.* You can let the executor continue on partial guidance, or you can raise the cap. A cap at the 1024 minimum is worth revisiting: on Anthropic's hard reasoning benchmark (n = 40 per configuration), 1024 truncated roughly 10 percent of calls, with mean output near 370 to 480 tokens. The recommended starting point of 2048 truncated almost none, averaged about 630 to 840 tokens against about 4,200 to 5,900 uncapped, and showed no detectable quality loss.